`BetaMessageThreadParam`, the Thread (server-held conversation state) type of the Claude API's beta Messages API, takes two forms. The `create` form asks the server to hold the conversation's state under the response's `id`:

```
{"type": "create"}
```

The `continue` form resumes from a previous response, so only the new turn's messages are sent:

```
{"type": "continue", "previous_message_id": ...}
```